Six measures make up Anthropic's list of how teams gauge the effect of agentic coding. Teams look at cross-team collaboration and onboarding speed, they run developer satisfaction surveys, and they track migration acceleration, time-to-completion and sprint throughput. Anthropic presents these as quantitative and qualitative approaches that go further than lines of code, in Chapter 04 of its guide "Scaling agentic coding across your organization".